Connectors let Claude Cowork work directly with a user's systems. The user adds one connector for each tool Claude should use and keeps control of permissions and access. In the feedback synthesis workflow, Zendesk is added as a custom connector, which lets Claude read support tickets and their tags so the product team hears what customers are saying verbatim. Google Drive is an optional connector in the same setup.